Over many sessions, a community theater's scheduling agent filled its memory file with warnings, including "never move a rehearsal." Nobody on the staff remembers writing that line. The developer is preparing to switch the agent to Claude Fable 5.2.

Memory files, notes, and instruction files collect cautions over time, and the model might have written some of them itself. Claude Fable 5.2 treats an instruction containing "never" as absolute, so the cleanup belongs before the migration. Cautions whose reason no longer holds should be deleted. Absolute rules should be rewritten with their scope and reason, for example: "Ask the director before moving a rehearsal in opening week, because the crew is already booked."

If a system is already stuck, restarting it with its memory and notes trimmed is worth considering. The developer's own confirmation step for risky or irreversible actions stays in place.